# Worked example: a Windows laptop that cannot use the Entra broker

An administrator has deployed Claude Desktop on 3P with Microsoft Foundry as the inference provider and has set `inferenceFoundryAuthFlow` to `broker`. That value sends the Microsoft Entra ID sign-in through the OS identity broker, which on Windows is Web Account Manager (WAM), a component that ships with Windows 10 and later. Normally the operating system shows its own account picker, the user chooses a work account, and the broker issues the token.

One employee with a new Windows 11 laptop instead sees "The OS identity broker is unavailable".

**Reading the message.** The administrator starts with the laptop, because this error means the device falls short of what the broker requires of it. The app registration is left alone for now. A missing broker redirect URI would have produced `AADSTS50011` or `AADSTS900971`, and **Allow public client flows** set to No would have produced `AADSTS7000218`.

**Checking the device.** For this error on Windows, the thing to confirm is whether the device is Microsoft Entra joined or Entra registered. The administrator finds that the laptop is neither, which accounts for the failure. WAM shipping with the operating system was not enough by itself.

**Looking at what WAM recorded.** To see the broker's side of the attempt, the administrator opens Event Viewer on the laptop and goes to:

**Applications and Services Logs → Microsoft → Windows → AAD → Operational**

WAM events appear in that log, so it is the place to look again if a brokered sign-in still fails after the laptop has been joined or registered.